An engineer on an observability team is comparing traces from several Claude Code sessions. Some developers add their own instructions to the system prompt, and he wants each trace to show those instructions and the tools the model could choose from.

Claude Code 2.1.346 covers both needs through its OpenTelemetry output, where each recorded step of a trace is called a span. The release added `OTEL_LOG_SYSTEM_PROMPTS`, which puts custom and appended system prompts on trace spans in terminal and SDK sessions. It is off by default, so he has to enable it before those prompts appear.

The same release changed `OTEL_LOG_TOOL_DETAILS` so that it also puts the names of the tools offered to the model on trace spans. With both options on, his traces carry the added prompts and the offered tool names.